**Troubleshooting: Claude reads a gauge in the wrong unit (Messages API, Python SDK)**

*Symptom.* You send a photo of a dial with a short question, and the number comes back right but the unit does not. The Claude Cookbook's vision notebook, published May 8, 2024, recorded this case; its code sets the model to `claude-opus-5-5`. Asked "What speed am I going?", Claude answered 140 kilometers/hour for a speedometer that showed 140 miles/hour.

*Fix.* Try few-shot prompting, which means showing solved examples before the real question. With images, the examples are alternating turns in the `messages` list. Each one is a `user` turn with a picture and the question, then an `assistant` turn that you write with the correct answer. The last `user` turn carries the real picture and the same question.

```python
import base64
from anthropic import Anthropic

client = Anthropic()
MODEL_NAME = "claude-opus-5-5"

def ask(path):
    with open(path, "rb") as f:
        data = base64.b64encode(f.read()).decode("utf-8")
    return {"role": "user", "content": [
        {"type": "image", "source": {"type": "base64", "media_type": "image/png", "data": data}},
        {"type": "text", "text": "What speed am I going?"},
    ]}

def answer(text):
    return {"role": "assistant", "content": [{"type": "text", "text": text}]}

message_list = [
    ask("70.png"), answer("You are going 70 miles per hour."),
    ask("100.png"), answer("You are going 100 miles per hour."),
    ask("140.png"),
]
response = client.messages.create(model=MODEL_NAME, max_tokens=2048, messages=message_list)
```

*Result.* With the 70 and 100 examples in place, the notebook's output changed to "The speedometer in the image shows that you are going 140 miles per hour."

*If the reading is still wrong.* Example images can teach Claude how to read a visual input, but the technique does not always work. It is worth testing on your own use case.